Automated review in Claude's Enterprise Frontier Safeguards is designed to be machine-only and ephemeral, according to Salesforce's Meir Amiel in an Anthropic interview published December 18, 2026. As he described it, customer content is analyzed in memory for the task, and the review system does not retain it. The output is deliberately narrow: Amiel said it is "intentionally limited to defined findings and operational signals, not customer content."